# SEP-1330 and the redesign of MCP enum schemas

SEP-1330 is a Model Context Protocol (MCP) proposal titled "Elicitation Enum Schema Improvements and Standards Compliance". Its author, chughtapan, created it on 2025-08-11 as a Standards Track proposal, and its status is now Final. A Final proposal stays on record as the design that was accepted. Protocol changes made after finalization do not appear in it, so an implementer takes authoritative requirements from the current MCP specification and its changelog.

The proposal concerns enums, which are fields whose value comes from a fixed list. In elicitation, the user is asked to choose from such a list and the choice is returned to the server. SEP-1330 found two faults in the `EnumSchema` that MCP had at the time. First, the schema attached display titles to values through `enumNames`, a property that is not standard JSON Schema. Second, it allowed only one selection, a limit that applied to elicitation and to any other schema object that might adopt `EnumSchema` later.

Each fault had a matching remedy. The proposal moved toward deprecating `enumNames` in favor of patterns that comply with JSON Schema, and it added multi-select enum schemas beside the single-choice ones. The new schemas were validated against the JSON specification.

SEP-1330 presented all of this as a set of non-breaking minor improvements. The older schema built on `enumNames` was not removed. It received the label "Legacy" and stayed supported for the time being, with the plan to mark it deprecated once MCP had a proper deprecation strategy.